The Claude API lists 19 models for programmatic tool calling in the Messages API, more than any other platform. Programmatic tool calling has Claude call your tools from code in a code execution container. The 19 include every Mythos model supported by the feature: Claude Mythos 5.2, Claude Mythos 5.1, Claude Mythos 5, and Claude Mythos Preview. The remaining 15 are Fable, Opus, Sonnet, and Haiku models that the other three supported platforms list as well.